**Glossary: three ways of looking something up on Claude Platform**

"Search" and "fetch" sound interchangeable in everyday speech. In the Claude API they name separate tools, and each entry below states what its tool goes looking for.

**Web search tool.** Its target is the web. It has two duties: running the search, and citing the results. An application that must answer an open question and show where the answer came from needs both duties. The basic version is declared like this:

```json
{"type": "web_search_20250305", "name": "web_search", "max_uses": 10}
```

**Web fetch tool.** Its target is a page whose address is already known. Given specific URLs, it fetches them and reads what is there. The point of doing so is to augment Claude's context, meaning the material that Claude works from in a request, with live web content. The basic version is `web_fetch_20250910`. One caution applies: if Claude fetches from a site, the publisher of that site might retain any parameters passed in the URL, even when web fetch runs in a configuration that is eligible for Zero Data Retention (ZDR).

**Tool search tool.** Its target is other tools. It discovers them and loads them on demand, so it is the choice when tools should be found and brought in as they are needed.

**Commonly confused: web search and tool search.** The shared word hides a difference in what comes back. A web search ends in cited results from the web, whereas a tool search ends in a tool that has been discovered and loaded. A question about this week's ferry timetable changes belongs to web search. Finding the application's own booking tool at the moment a traveler wants a ticket belongs to tool search.